When a company reports quarterly earnings, management issues guidance, macro conditions shift or an analyst revises assumptions, the financial model for that company needs new numbers. Estimates have to be adjusted, valuation recalculated and material changes flagged. Anthropic publishes a skill for this work, named model-update, inside the earnings-reviewer agent plugin of its GitHub repository anthropics/financial-services. The path to the file is `plugins/agent-plugins/earnings-reviewer/skills/model-update/SKILL.md`.